# Design note: approvals, attribution, and passwords in Claude Duet

Claude Duet, a waitlist research preview for Pro, Max, and Ultra plans in the US, India, Indonesia, Brazil, and Japan, acts inside a person's connected apps and uses its own cloud browser for sites that have no connector.

## The threat: prompt injection

Much of what Claude Duet reads, such as email and web pages, was written by other people. That text can carry instructions meant to mislead it, an attack called *prompt injection*. Claude Duet is built to handle what it reads as information and to act on what its user asks. No defense is perfect, however, and that is one reason consequential actions require the user's approval.

## Approval before consequential actions

Four kinds of action are gated: sending a message, making a payment, signing a document, and deleting anything. Before each, Claude Duet is designed to display what it intends to do and wait for a yes. An absent user doesn't stall the whole job. Claude Duet finishes the remaining parts of the task and raises the pending approval again later.

## Traceable answers

A figure or summary from Claude Duet arrives with its origin: the email, file, or spreadsheet it was drawn from. The user can then check a total against the named spreadsheet.

## Conduct in the browser

Websites set rules for agents, and Claude Duet aims to follow them. Passwords travel by a separate path. When a site requests one, the user enters it in a separate form on their own device, and the form passes it directly to the browser. The browser is designed to keep the password out of the chat with Claude Duet.